**The head conversation restart after staffing the desk**

The head-of-research conversation in the research-desk workshop, part of Anthropic's cwc-workshops repository, restarts once the participant clicks "Staff the desk" in Act 2. That step creates a new memory store, `desk-memory`, and the restart lets the next session mount it. The reason is a rule of Claude Managed Agents: resources attach when a session is created. The conversation from Act 1 began before the store existed, so a fresh session is what carries the mount.